A product manager at a furniture retailer has one agent that knows the supply side, one that knows customer demand and one that checks the numbers. He wants them to talk a launch decision through together, much as colleagues would in a meeting, and to check each other's work.

The pattern that fits is group chat orchestration, one of the collaborative multi-agent variations described in Anthropic's "Building Effective AI Agents" guide. Several agents take part in a shared conversation thread and collaborate through discussion. The guide says the pattern lets agents solve problems, make decisions or validate work. Because it belongs to the collaborative family, coordination comes from the agents' interactions rather than from a central authority. The manager would have all three agents participate in the same thread and discuss the launch there.